A bookkeeper helps several small Etsy shops with their pricing. One client has asked him to look at a Claude add-on for discount math, and before agreeing he wants to know what comes with it and which outside address it talks to.

The plugin is Sale & Profit Check for Etsy, and its marketplace listing names one connector and five skills. The connector is Makebox, which connects to mcp.makebox.ai. The skills each cover one pricing question:

- check-sale-profit: what a sale or discount does to profit.
- choose-sale-dates: the next good moments for a sale.
- find-discount-limit: the biggest discount that keeps a chosen profit or margin.
- price-change-check: what raising or lowering a price does to profit per sale.
- profit-by-listing: profit and margin for each listing at the current price.

So his answer for the client is one connection, to mcp.makebox.ai, plus those five skills.